**Category keywords: project management, coding, chat and documents**

The cowork-plugin-customizer skill in Anthropic's anthropics/knowledge-work-plugins repository has an MCP reference that maps tool categories to keywords for `search_mcp_registry`, the tool that searches the MCP directory for connectors. Four of its categories and their keyword lists are:

- `project-management`: `["asana", "jira", "linear", "monday", "tasks"]`
- `software-coding`: `["github", "gitlab", "bitbucket", "code"]`
- `chat`: `["slack", "teams", "discord"]`
- `documents`: `["google docs", "notion", "confluence"]`